The address antitrust@modelcontextprotocol.io is the Model Context Protocol (MCP) project's contact for matters addressed by its Antitrust Policy, the policy that applies to project forums where competitors may be present. A person writing to it sends an email and references "Antitrust Policy" in the subject line of the message.